File checks, a beta feature of Inference hooks on Claude Enterprise, let an organization's endpoint base its decision about an uploaded file on three kinds of information. The endpoint can use the file's details, its Microsoft sensitivity label, or its content. The result is either to allow the file or to deny it, and that decision comes before Claude stores the upload.